Stored memory and instruction files that others can change, such as `AGENTS.md` or `CLAUDE.md`, go only in a `tool_result` block when the user would not expect Claude to trust them. The rule covers the first version as well as later ones. Three places are ruled out: a system message, which Claude follows as the developer's own instruction; the text of a user message; and, in new conversations, `system`. Trusted files differ. One the user expects Claude to follow can sit in a user message, and an instruction file that only the developer controls can sit in a system message.